Eight Balance Sheet rows are named for bold type: Total Current Assets, Total Non-Current Assets, Total Other Assets and Total Assets, then Total Current Liabilities, Total Non-Current Liabilities, Total Equity, and Total Liabilities and Equity. Eight more are named on the Income Statement (P&L) tab, running from Gross Revenue through Total Cost of Revenue, Gross Profit, Total SG&A, EBITDA, EBIT and EBT to Net Profit After Tax. Other summary rows are bolded too. Both lists appear in the formatting reference of the 3-statement-model skill in Anthropic's anthropics/financial-services repository.